An operations manager at a furniture importer keeps her team's work in Wrike but does much of her thinking in Claude. She wants to check priorities and change plans without leaving the conversation to open the other application.

The Wrike plugin in the Claude marketplace is meant for this. Its tagline reads "Manage, update and move work forward from Claude", and its listing says it gives access to a Wrike workspace directly from Claude to plan, prioritise, update and track work. Those four activities match what she wants to do from the chat.

To get it, she goes to claude.com/marketplace/plugins/wrike and uses the "Add to Claude" link, which opens in a new tab.